The consents and contracts column sets are two of the layouts in the CSV export of the integration-management skill, part of Anthropic's corporate-legal plugin for post-closing M&A tracking. In both, `pa_deadline` refers to the purchase agreement (PA) deadline.

Consents:

```
id, counterparty, contract_type, required_consent, pa_deadline, status, assigned_to, obtained_date, notes
```

Contracts:

```
id, name, counterparty, contract_type, annual_value, assignment_mechanism, tier, required_consent, pa_deadline, status, assigned_to, notes
```